**Pausing the litigation-legal cold-start interview**

The cold-start interview of the litigation-legal plugin (anthropics/claude-for-legal) can be paused by saying "pause", "stop" or "let me come back to this". The skill then has Claude write a partial configuration with this comment at the top:

```
<!-- SETUP PAUSED AT: [section name] — run /litigation-legal:cold-start-interview to resume -->
```

Unanswered fields get `[PENDING]` markers. These are distinct from `[PLACEHOLDER]`, which marks questions that the user deliberately skipped. Claude is to tell the user about this option up front.